# Design note: multi-model features after adopting Claude Fable 5.2

Our service involves more than one model in two places: a router that reassigns conversations, and the advisor tool, in which an executor model is paired with an advisor model. Upgrading the primary model from Claude Fable 5.1 to Claude Fable 5.2 constrains both.

**Router.** Adaptive thinking is always on for Claude Fable 5.2, and its reasoning travels through a conversation in thinking blocks. Most other models can't read those blocks. Routing a conversation back to Claude Fable 5.1, for example, discards them and raises no error, so error monitoring won't reveal the loss. We will list every model-to-model switch that the router and our fallback path can make, then check each one for whether it keeps the reasoning.

**Advisor.** With Claude Fable 5.2 executing, the advisor must be Claude Fable 5.2 or Claude Mythos 5.2. The advisor's `model` therefore changes in the same release as the executor's ID, and we will set it to `claude-fable-5-2`. The other permitted value, `claude-mythos-5-2`, requires verification through one of Anthropic's verification programs.

**Measurement.** Results gathered on Claude Fable 5.1 get replaced by a fresh eval run. That run includes an effort sweep, meaning the same tasks at different settings of the effort parameter, which governs thinking depth. Our baseline is `high`, since Claude Fable 5.2 runs at `high` effort by default.

**Remaining work.** Switches, the advisor, and evals are three of the five recommended review items. The other two, history editing and the computer use tool, are tracked separately.